Anthropic's Claude Code, Level 2 workshop is meant for technical individual contributors and leaders. The roles range from engineers and data scientists to engineering managers, directors and CTOs, working in engineering, IT and infrastructure, data, AI or product. Attendees should either have finished Claude Code, Level 1 or already use Claude Code hands-on. They should also have had early wins with Claude Code and be ready to hand it whole projects.